**Q: Does the Claude Enterprise sign-out revoke third-party app access too, or just Anthropic's own apps?**

The app doesn't matter. What counts is who the OAuth token was issued for. The beta Admin API request `POST /v1/organizations/users/{user_id}/sign_out` ends tokens issued for your organization, whether Claude Code or a third-party app holds them, and those apps have to sign in again. Expect a token to stop immediately in almost every case, and within an hour at the latest.

Tokens are the only part of the sign-out that's scoped to your organization. Those issued for other organizations stay valid. So do tokens issued to the person's account and not to an organization, and this request has no way to end those.